**The second-opinion model is no longer accepted**

A data migration agent converts database scripts and consults another model on difficult steps. It does this through the advisor tool, a beta feature of the Claude API, with Claude Sonnet 5.5 set as the advisor. The developer upgrades the main model to Claude Sonnet 5.6, leaves the advisor alone and receives a 400 error.

Claude Sonnet 5.6 accepts fewer advisors than its predecessor. When a request runs on Claude Sonnet 5.6 and names Claude Sonnet 5.5 as the advisor, the API rejects it with that error.

The solution is to switch to a supported advisor. Claude Sonnet 5.6 itself is one, so the developer can use `claude-sonnet-5-6` in both roles. Because the fix changes the agent's tools, she applies it in new conversations, which avoids the "bound to a different conversation" error that Claude Sonnet 5.6 returns by default.